**Q: What's the overall flow when I run Anthropic's launch-your-agent skill in Claude Code?**

The skill's interview reference, `references/interview.md`, sequences a Claude Managed Agents build as "v0 first, upgrades after". The v0 is the first working version of the agent, and anything bigger is planned as a later version. There are six steps:

1. A light open and an interview about what you want to build.
2. Staging, where payloads and the launch sequence are prepared.
3. Launching v0.
4. Work done while the v0 session runs.
5. Grading and iterating.
6. Making it yours ("make it theirs"), which covers the scheduled deployment if there is one and ends with `/wrap-up`.